An academic support advisor at a law school wants to know what yardstick a practice tool applies before she suggests it to graduates. For essays, the bar-prep-questions skill in the law-student plugin of Anthropic's claude-for-legal repository has Claude grade the student's finished answer on four criteria. Issue spotting covers what the student caught and what they missed. Rule statements are checked for accuracy and completeness. Analysis asks whether the rule was applied to the facts, or whether the student only restated the rule and the facts side by side. Organization asks whether the essay follows IRAC/CRAC or an equivalent structure and whether it is readable. Grading begins after the student has written the essay.